**Q: I have a legal problem of my own and was hoping to work it out with the law-student plugin. Where does it send people in my position?**

To a lawyer. The cold-start-interview skill of the law-student plugin (Anthropic's claude-for-legal repository) says a study tool is the wrong starting point for a real legal issue of your own, and it calls your jurisdiction's lawyer referral service the fastest route. It lists the state bar in the US; the SRA or Bar Standards Board in England & Wales; the Law Society in Scotland, Northern Ireland, Ireland, Canada or Australia; or your jurisdiction's equivalent. Legal aid organizations for individuals and local law school clinics are also mentioned. You may still use the plugin to learn the area, provided you don't treat that learning as advice.